The web team at a yoga studio wants its class page to show the title, start time and joining link for an online session, given only the Zoom meeting number. The Zoom plugin's webhook example in anthropics/knowledge-work-plugins fetches those details from Zoom's REST API with a GET request and a Bearer token. The example's helper `getAccessToken()` returns that access token from Zoom's OAuth endpoint.

```javascript
async function getMeetingDetails(meetingId) {
  const token = await getAccessToken();

  const response = await axios.get(
    `https://api.zoom.us/v2/meetings/${meetingId}`,
    { headers: { 'Authorization': `Bearer ${token}` } }
  );

  return response.data;
}
```

The example's route does not pass the whole response along. It returns four fields to the caller: `id`, `topic`, `start_time` and `join_url`. For the studio, `topic` is the title, `start_time` the schedule and `join_url` the link.